Claude Science, design systems, Claude Security, and Claude Code contribution metrics from GitHub are all in beta, yet customer-managed encryption keys (CMEK) on Claude Enterprise treat them differently. Claude Science and design systems are encrypted with the customer's key. Claude Security and contribution metrics are off, whatever the organization's settings say. As a general rule, beta and research preview features might not be covered and can break in CMEK organizations. Anthropic's list of turned-off or changed features is not exhaustive, so a team should review it before setting up CMEK.